**Briefing for administrators: `permissions.blockWritesOutsideWorkingDirectories` in Claude Code**

**What changed.** Anthropic's changelog announced a Claude Code setting that lets the Write, Edit, and NotebookEdit tools refuse paths outside the working directories. It follows an existing control: a matching setting for reads was already available when this one was announced.

**Requirements and rollout.** The minimum version is Claude Code 2.1.314, and later versions also qualify. Managed settings are a supported way to distribute it, so an organization can deploy the setting there. Before a rollout, check that the Claude Code installations concerned meet the version requirement.

**Permission modes.** The restriction applies in every permission mode. An administrator does not need to work out which mode a developer is using to know whether the three tools are held to the working directories, because no mode is exempt from the setting.

**The gap to plan for.** Deploying the setting does not confine shell commands, which lie outside its scope along with MCP tools and hooks. For shell commands, the changelog's instruction is direct: "Use sandboxing to limit where shell commands write." A team that deploys the setting through managed settings and also wants limits on shell writes should treat sandboxing as a separate piece of work.